The owner of a virtual cooking school has watched the video bill climb for three months and asks her developer what they can actually do about it.

The Zoom plugin's minutes-calculation guide, in the anthropics/knowledge-work-plugins repository, lists four cost-optimization practices for Zoom SDK usage:

1. **Monitor daily usage**, with alerts set up for unusual spikes.
2. **Track by use case**, to identify which features consume the most minutes.
3. **Optimize session duration** by encouraging efficient meetings.
4. **Review participant patterns** to identify inactive participants.

These follow from how the guide describes billing. The Video SDK charges in participant-minutes, the sum of each participant's session duration, so both long sessions and extra attendees add to the total. The Meeting SDK charges in host minutes, based on meeting duration rather than participant count. For the school, that means separating live classes from other features and checking who stays connected while inactive.